Four inquiries reach an estimator in one morning: one with a drawing, one with dimensions typed into an email, one resembling a part the shop has made before, and one with a 3D file attached. She needs a model for each to price the work.

Step 7 of the `rfq-to-quote` skill in the Claude for Manufacturing plugin is the design step, and it has a path for each case. Path C2 starts from a drawing and path A from text specs; both build an estimating model in a new document with create-from-scratch calls. Path B adapts a prior part's model by opening it, saving it as a new document and applying parameters there, a mechanism shared with `design-space-explore` and laid out in `adapt-prior-model.md`. Path C1 imports a customer's STEP file, and that path is unverified.